As its title indicates, the Claude Fable 5.2 and Mythos 5.2 System Card documents a pair of models: Claude Fable 5.2 and Claude Mythos 5.2. It is a system card, a document that describes Claude models in detail, and it is published at https://www.anthropic.com/document/claude-fable-5-2-mythos-5-2-system-card. Both 5.2 models are covered by this one card.